Switching an agent from `claude-sonnet-4-6` to `claude-sonnet-5-5` does not change the release status of the per-user credential storage that its sessions use. The status is beta on both, and on every other model as well. The reason is that this storage is part of the Claude Managed Agents API, whose status is beta across all models. The feature in question is called vaults.